**Is citing switched on for the request or for the passage? (Go)**

A developer sending retrieved text to the Claude API may look for a citation switch among the request's top-level parameters. For `search_result` blocks in the Anthropic Go SDK, the switch is found on the block that holds the passage. After building an `anthropic.SearchResultBlockParam`, fill its `Citations` field with an `anthropic.CitationsConfigParam` and set `Enabled` to `anthropic.Bool(true)`.

```go
result := anthropic.SearchResultBlockParam{
    Source:  "https://docs.example.com/themes",
    Title:   "Themes",
    Content: []anthropic.TextBlockParam{{Text: "Dark mode is under Settings."}},
}
result.Citations = anthropic.CitationsConfigParam{Enabled: anthropic.Bool(true)}
```